The identity that your cloud attaches to the host is one of two routes by which a self-hosted Claude Managed Agents server obtains credentials. Environment variables are the other. Ordinary configuration travels separately: the server reads its settings from one YAML file, which is `compose.config.yaml` on Docker Compose and the `server.config` value of the server Helm chart on Kubernetes. Credentials never go in that file on either platform.